**Starting the recovery of missing chat or task files**

Before deleting anything on the new device, a user of Claude Desktop on third-party (3P) whose earlier export omitted chat or task files needs a good replacement export. It's created on the old device, with a date range wide enough to include every incomplete session. The final screen of the export deserves a check: needed items listed there mean the process should pause until that problem is fixed. The update comes first of all, and both the old and the new device must be on 6.6395.0 or later.